A missing connector of its own is no reason for Anthropic's small-business plugin to pitch a competing tool to a business owner; that is forbidden. The plugin instead presents three options in a set sequence, a single time, with the trade-off kept to one line. The sequence runs from already having the connector, to connecting the tool, to falling back. The plugin's connector neutrality rule phrases it as "We have it, or we connect it, or we fall back."